**Four kinds of sandbox resource in Bedrock session responses**

Code that reads a Claude Managed Agents session's sandbox resources from API responses on Amazon Bedrock can meet four types. They are `BetaManagedAgentsBedrockMemoryStoreResource`, `BetaManagedAgentsS3MountResource`, `BetaManagedAgentsS3ObjectResource` and `BetaManagedAgentsSandboxPathResource`, and each returned resource is one of them. The beta API groups these four response types under the single name `BetaManagedAgentsBedrockSessionResource`.